Homeowners using a solar sizing assistant always ask a second question, usually a changed number. The developer wants Claude to build on its first calculation instead of starting cold.

The Claude Messages API pattern is to append the first response's full `content`, which includes the thinking blocks that carry Claude's reasoning, and then call again with the same `thinking` setting. In Python with Claude Opus 5.6:

```python
import anthropic

client = anthropic.Anthropic()
messages = [{"role": "user", "content": "I use 900 kWh a month. How many 400 W panels?"}]

first = client.messages.create(
    model="claude-opus-5-6",
    max_tokens=16000,
    thinking={"type": "adaptive"},
    messages=messages,
)

messages.append({"role": "assistant", "content": first.content})
messages.append({"role": "user", "content": "What if I add an electric car?"})

second = client.messages.create(
    model="claude-opus-5-6",
    max_tokens=16000,
    thinking={"type": "adaptive"},
    messages=messages,
)
```

The assistant turn receives `first.content` untouched, including blocks with empty text. The answer is read from the blocks in `second.content` whose `type` is `"text"`.